Scope decides whether a personal or service account key can read Claude Code usage reports. Scoped to the organization, the key is accepted and acts with the permissions of its user or service account. Scoped to one workspace, it fails, and workspace keys fail too. The alternatives are an access token with the `org:admin` scope or a Console Admin API key. Together these make up the Admin API credentials that the Claude Code Analytics API requires.